`RTMSManager.on(...)` registers a handler for media that Zoom's RTMSManager delivers from Realtime Media Streams (RTMS). The Zoom plugin for Claude's quickstart listens for four events with two payload shapes. Handlers for `'audio'` and `'sharescreen'` receive `{ buffer, userName }`, while handlers for `'transcript'` and `'chat'` receive `{ text, userName }`.

```javascript
RTMSManager.on('audio', ({ buffer, userName }) => {
  console.log(`Audio from ${userName}: ${buffer.length} bytes`);
});

RTMSManager.on('transcript', ({ text, userName }) => {
  console.log(`${userName}: ${text}`);
});
```